To fix typos in a game's long dialogue scripts, a localization developer has been pasting small fragments into a Claude Fable 5.1 agent and stitching the results back by hand. Given a full script, the agent tended to rewrite all of it for a one-line correction.

A short instruction addresses the rewriting directly. Append this to the system prompt or to the first user message:

```text
The number of tokens used to edit files is best minimized, all else being equal. Therefore, when it will not affect the end result, try to surgically edit a file rather than rewrite the entire thing.
```

Claude Fable 5.1 rewrites entire text files more often than Claude Fable 5, and that spends extra output tokens and time unless the file is short or mostly changing. With the instruction in place, Claude Fable 5.1 handles small and medium changes the way Claude Fable 5 does.